A weather-data company is putting a report-writing agent on its Kubernetes cluster. The engineer looks for ready-made images to pull, and by habit plans to tag everything with a commit hash.

For self-hosted Claude Managed Agents, he builds three images himself, and both Helm charts expect the tag to be the release's version. That version appears in the release archive's name after the `v`. `PLATFORM` is the architecture of the cluster's nodes, and `REGISTRY` is a registry that the cluster can pull from. He substitutes his own values and runs these commands from the extracted archive's top directory:

```bash
REGISTRY=us-docker.pkg.dev/my-project/cma
TAG=1.2.3
PLATFORM=linux/amd64

docker buildx build --platform "$PLATFORM" -f kubernetes/server/Dockerfile -t "$REGISTRY/cma-server-image:$TAG" --push .
docker buildx build --platform "$PLATFORM" -f kubernetes/dispatcher/Dockerfile -t "$REGISTRY/cma-dispatcher:$TAG" --push .
docker buildx build --platform "$PLATFORM" -t "$REGISTRY/cma-sandbox:$TAG" --push kubernetes/sandbox
```

The sandbox build takes `kubernetes/sandbox` as its context, while the other two use the top directory.